**Retrospective: three wrong assumptions in a spend-monitoring job**

A finance engineer at a Claude Enterprise organization built a nightly job on the Spend Limits API with the Python SDK. It started from this listing of each member's effective monthly limit (the limit that applies after inheritance) and period-to-date spend, with the Enterprise Admin API key in `ANTHROPIC_API_KEY`:

```python
client = anthropic.Anthropic()

effective_limits = client.beta.organization.spend_limits.effective.list(limit=20)

for effective_limit in effective_limits:
    scope = effective_limit.scope
    if scope.type == "user":
        amount = effective_limit.amount or "unlimited"
        print(f"{scope.user_id}: {effective_limit.period_to_date_spend} of {amount}")
```

**Assumption 1: `limit=20` returns twenty members.** The engineer meant to sample a few rows and got the entire organization. The SDK fetches the next page during iteration, as the `ant` CLI does, so `limit` is a page size. The code was correct for a full listing, and only the expectation changed.

**Assumption 2: a group shares one budget.** A later version summed the spend of everyone in a group and raised an alert when the total passed the group's limit. The alerts were false. A group spend limit is a default applied to each inheriting member separately, and it gates that member's own spend. The job now compares each member's spend with that member's limit.

**Assumption 3: the levels are fixed.** The job labeled rows by `source`, the field that names where a limit resolved from, and raised an exception for anything other than `user`, `seat_tier`, `rbac_group` or `organization`. Review caught this before it caused a failure. Scope types are an open set, so the job now passes unknown values through with a generic label.